**`CLAUDE_CODE_SYNC_SKILLS`**

`CLAUDE_CODE_SYNC_SKILLS` is a Claude Code environment variable for non-interactive runs on a machine that hasn't synced the user's claude.ai skills before. Set to `1`, it makes the run wait for the skill list before it answers the prompt.

```bash
export CLAUDE_CODE_SYNC_SKILLS=1
```

The variable is useful because a short non-interactive run can finish before a newly added claude.ai skill has downloaded. When that happens, the skill isn't lost; a later session downloads it.